**Message Batches API**

The Message Batches API is a part of the Claude API that processes large volumes of Claude requests asynchronously. Sending requests in batches comes with a 50% cost reduction. The Claude Cookbook covers this API in the recipe "Batch processing with Message Batches API", written by Alex Albert, dated October 2024 and filed under the Responses category.